RT (Request Tracker) is a plugin listed in the Claude marketplace on claude.com. It is an MCP server, meaning a server that gives Claude a set of named tools to call, and it connects Claude to a live RT (Request Tracker) instance via the REST2 API. Its listing sums up the job as searching tickets, managing queues, adding comments and replies, and updating ticket fields.